"What do we actually have to supply?" asks an engineer at a semiconductor design house whose internal chip-documentation assistant uses Claude's most capable models. The company prefers that Anthropic keep no prompts or responses, and the engineer needs a list of moving parts.

Enterprise Frontier Safeguards (EFS), in beta, is Zero Data Retention (ZDR) for eligible organizations that use those models. It includes two parts. The first is customer-owned storage, where Sealed Safety Data is written. The second is review of Safety Cases by people at the organization itself. The company therefore supplies both storage and reviewers.

Coverage has a boundary. EFS covers Messages API requests in a workspace configured for EFS, regardless of model. It does not cover data that Claude Platform features store for their own use, such as Files API uploads, code execution containers, Batch API results, and Claude Managed Agents sessions.